Commands with a long `sleep` stopped being blocked in Claude Code 2.1.349 and now run, on every provider. Such a command moves to the background at its timeout, or when you send a message. The move affects hooks: a `PostToolUse` hook gets little or no output from a `sleep` command that went to the background. This setting avoids that, but it turns off all background tasks:

```
CLAUDE_CODE_DISABLE_BACKGROUND_TASKS=1
```